Marcus manages accounts at a small digital agency that maintains websites for a brewery, a dental group and a bicycle brand. Each client has its own Agility CMS instance, and he would like to check on all three without starting a new chat for each.

The Agility CMS MCP server, the connector offered in the Claude marketplace that links AI assistants to Agility, works across multiple Agility instances under one account. Its listing names agencies and enterprises with several brands as the users this serves: they can switch contexts in a single conversation. The condition is that the instances sit under the same account. If Marcus's account covers all three clients, he can review the brewery's pages and then turn to the bicycle brand's content in the same conversation.